**Multi-line instructions for Claude in a Terraform-managed Slack channel**

*A chatty developer asks:* My instructions for Claude run a couple of lines, and I hate escaping newlines. Any clean way in the Claude Tag channel resource?

*Answer:* Use a heredoc inside `settings`, next to `enabled`. The `slack` attribute names the channel by Slack's own IDs:

```hcl
resource "anthropic_beta_claude_tag_slack_channel" "releases" {
  slack = {
    workspace_id = "T01ABCD2EFG"
    channel_id   = "C0123456789"
  }

  settings = {
    enabled = true

    instructions = <<-EOT
      Reply in the thread where you were asked.
      Start with the release status.
    EOT
  }
}
```

Leave `slack` fixed afterward. Pointing it at another channel with deletion protection off removes the first channel and deletes its sessions and memory irreversibly. On an already set-up channel, the first apply also clears omitted settings for good. The Claude Tag API is a beta for Claude Enterprise organizations.